**How to stream a Claude Managed Agents session in Python**

This procedure follows a Claude Managed Agents session in real time with the Python SDK. The session event stream is in beta under the header `managed-agents-2026-04-01`. The code assumes an SDK client named `client` and an existing `session`.

1. Open the stream with `client.beta.sessions.events.stream(session.id)`. Do this first, because a stream delivers only the events emitted after it opens.
2. Inside the `with` block, send a `user.message` event with `client.beta.sessions.events.send`.
3. Iterate over the stream and branch on `event.type`.

```python
with client.beta.sessions.events.stream(session.id) as stream:
    client.beta.sessions.events.send(
        session.id,
        events=[
            {
                "type": "user.message",
                "content": [{"type": "text", "text": "Summarize the repo README"}],
            },
        ],
    )

    for event in stream:
        match event.type:
            case "agent.message":
                for block in event.content:
                    if block.type == "text":
                        print(block.text, end="")
            case "session.status_idle":
                break
            case "session.error":
                error_message = event.error.message if event.error else "unknown"
                print(f"\n[Error: {error_message}]")
                break
```

Each `agent.message` has a `content` list, and the loop prints only the blocks whose type is `text`. The loop has two exits. It stops on `session.status_idle`, which means that the agent is waiting for input, and it stops on `session.error`, the event through which a session reports errors. The error branch checks that `event.error` is present before reading its `message` and falls back to `"unknown"` otherwise.

Expect the printed text to appear in whole messages. An `agent.message` event is buffered and is emitted only once the model request that produced it has completed.